# Worked Example: Attributing Spend in One Chat with the Claude Science Plugin

A biologist has Claude Science turned on in Claude and holds a three-reply chat in January 2027. Her organization has no restrictions such as HIPAA or customer-managed encryption keys. The question is which parts of the chat count as Claude Science spend.

The rule works reply by reply. Once Claude uses one of the Claude Science plugin's tools or skills, the rest of that reply counts as Claude Science spend.

| Reply | What Claude does | Attribution |
| - | - | - |
| 1 | Answers without using the plugin | Chat or Cowork spend |
| 2 | Uses a plugin skill, then continues writing | Claude Science spend for the rest of the reply after the skill is used |
| 3 | Rewords a paragraph without using the plugin | Chat or Cowork spend |

Reply 3 is the one that is easy to misjudge. It follows a reply that used the plugin and sits in the same chat, yet it is still Chat or Cowork spend, because a reply that doesn't use the plugin is not Claude Science spend.

Two changes to the setup would alter the result for reply 2:

- **An earlier date.** Had the chat taken place on December 10, 2026, reply 2 would be Chat or Cowork spend, since that is how plugin use before December 18, 2026 is counted.
- **A restricted organization.** Where restrictions such as HIPAA or customer-managed encryption keys apply, plugin use is counted as Chat or Cowork spend.

Under either change, none of the three replies would produce Claude Science spend.